Eleven tools appear on one Claude marketplace listing for email finding and verification. Grouped by name, the four email tools are `email_finder`, `email_verifier`, `email_enrichment`, and `email_count`, while the two phone tools are `phone_finder` and `phone_validator`. The remaining five are `domain_search`, `author_finder`, `linkedin_finder`, `similar_finder`, and `technology_finder`. All of them belong to the Tomba MCP Server, which integrates with the Tomba.io API.